**Q: I ran the knowledge graph eval from claude-cookbooks and got a decent relation recall. Can I report that as the share of relations my extractor got fully right?**

No. Treat the reported relation recall as an upper bound. The knowledge graph evaluation in Anthropic's claude-cookbooks repository matches a relation on its two endpoint entities and ignores the wording of the predicate, the label on the link between them.

As a result, the number measures whether the extractor found the right connections, not whether it labeled them correctly. An edge labeled "destroyed" would be credited where "commanded" is the correct label, provided it joins the same two entities as a hand-labeled gold pair.